Camila typed a custom timing pattern so that Claude would review her data pipeline's repository at nine on weekday mornings. The runs arrive hours away from nine on her clock.

The cause is how Claude Code cloud scheduled tasks (research preview on Pro, Max, Ultra, Team and Enterprise plans) read a cron expression, the pattern entered under **Custom** in a task's edit dialog. An expression of five fields alone uses UTC, so this one runs at 9:00 AM UTC on weekdays:

```text
0 9 * * 1-5
```

Camila fixes it by converting her local hour to UTC. If the field opens with a `CRON_TZ=` prefix, she has two choices: keep the prefix and write the hours in its zone, or delete it and write them in UTC. Preset frequencies differ, because their time is entered in the local time zone.